**Granting the agent permission to write logs**

For container logs from the long-horizon coding agent demo to be written to CloudWatch Logs, the AgentCore execution role needs permissions that the CDK stack left out. LEARNINGS.md in `anthropics/riv2025-long-horizon-coding-agent-demo` fixes this with an inline policy allowing `logs:CreateLogGroup`, `logs:CreateLogStream`, `logs:PutLogEvents`, `logs:DescribeLogGroups` and `logs:DescribeLogStreams` on one resource, with your own region and account number filled in:

```
arn:aws:logs:<REGION>:<ACCOUNT_ID>:log-group:/aws/bedrock-agentcore/*:*
```

That patches the role by hand. Fixing the cause at its root, which remains outstanding, means putting `logs:*` into the stack's `AgentCoreCloudWatchPolicy`.